**Is there a picture anywhere of how the Chief of Staff Agent example fits together?**

Yes. The Chief of Staff Agent is an example in Anthropic's claude-cookbooks GitHub repository, in the `claude_agent_sdk/chief_of_staff_agent` directory among the Claude Agent SDK recipes. The file to open there is `flow_diagram.md`, titled "Chief of Staff Agent Architecture". It documents the design with two diagrams written in Mermaid. The first is a component graph, declared with `graph TD`, that shows the parts of the agent and how they connect. The second is a sequence diagram, declared with `sequenceDiagram` under the heading "Expected Agent Communication Flow", that traces the messages expected to pass between the user, the main agent and the other participants during one request.